A member's permission to run Smart Reports in Claude can be scoped by a directory attribute, for example department or cost center, instead of by groups. When such values enter or leave the member's scope, the `claude_insights_resource_access_updated` event from `GET /v1/compliance/activities` reports the values and the attribute separately. Newly granted values are listed in `added_scope_attribute_values` in the customer directory's own text, and withdrawn values in `removed_scope_attribute_values`. The attribute each list belongs to (such as "department" or "cost_center") is given in `added_scope_attribute` and `removed_scope_attribute`, and each stays unset if no value moved in its direction.